Priya maintains a plugin marketplace for a developer community. Many of its listings point at code in other people's repositories, each locked to one exact commit. Every few weeks she notices that those locks lag behind the authors' latest work, and updating them by hand eats her evenings.

The `bump-plugin-shas` action handles this chore. It is a composite GitHub Action in the anthropics/claude-plugins-community repository, and it performs a nightly refresh of the pinned commit SHAs for external marketplace entries, meaning plugins whose code lives in another repository. The action is bot-free: it needs no GitHub App. It is the companion to the `validate-plugins` action, which acts as the gate on the marketplace and changed plugins, while `bump-plugin-shas` is the maintenance loop that finds stale pins, validates them at the new commit, and opens one pull request.